A helper function in a furniture retailer's assembly-guide generator builds a browser link for every assistant run. Its author hunts through the creation response for a value telling him which workspace to put in the URL, and finds none.

He will not find one, because the Claude Managed Agents session response has no workspace field. The Console link has the form `https://platform.claude.com/workspaces/{workspace}/agents/sessions/{session.id}`, and `{workspace}` means the workspace that the API key belongs to. The word `default` is correct only for the organization's Default workspace. Any other workspace needs its ID, which he can read from the Console URL bar or store as a config value alongside the API key.

Hard-coding `default` for a session that lives elsewhere leads to a "Session not found" page. Its **Search workspaces** button locates the session, but no automatic redirect happens.